Getting both halves of the Claude Agent SDK's Simple Chat App demo running takes a single start command, with no separate launch for the server and the browser UI. With Node.js 18+ available and `ANTHROPIC_API_KEY` set, install the app:

```bash
npm install
```

Then bring up the backend and the frontend at once:

```bash
npm run dev
```

These two npm commands are the full install and run procedure for `simple-chatapp` in anthropics/claude-agent-sdk-demos.